The MCP Tasks and Events Working Group sets approval levels by type of decision. An additive change to the Model Context Protocol specification needs WG consensus and then Core Maintainer approval. A breaking or fundamental spec change needs WG consensus, then Core Maintainer approval plus wider review. Scope expansion requires Core Maintainer approval, and WG Member sponsors handle the approval of WG Members.